**Q: I'm new to Zoom's SDKs. How does the Zoom plugin for Claude break down the React Native version of the Video SDK?**

It sorts the Zoom Video SDK for React Native into three areas: the core wrapper, helpers, and types and enums. That grouping comes from the React Native module map, a reference file in the video-sdk skill of the partner-built Zoom plugin in Anthropic's knowledge-work-plugins GitHub repository. The core wrapper holds `native/ZoomVideoSdk` and the provider/hooks modules. Helpers are grouped by feature, such as session/user, audio/video/share, and chat plus the command channel. Types and enums take in join/init config types, an event enum/type map, and several enum families. The file lives at `partner-built/zoom-plugin/skills/video-sdk/react-native/references/module-map.md`.